**Q: I have the `/notifications` command in Claude Code and a custom status line. Where should I look for new notifications?**

Look below your status line. If you can run the `/notifications` command, Claude Code places new notifications beneath the bar that shows your status line script's output. That placement is tied to being able to run the command. System notifications are positioned differently: outside fullscreen rendering, items like auto-updates display on the right side of the status line row, and transient notifications such as the context-low warning cycle through that same area. In fullscreen rendering, Claude Code gives notifications a row of their own.